To see which plugins and plugin marketplaces a Claude Enterprise organization has, down to members' personal plugins and the files in them, call the Admin API. The same API returns connectors and the connector requests that members make (in beta). Expect identifying data in the results: user IDs, and for some reads names and email addresses too. The Compliance Access Key scope that permits these Admin API reads is `read:compliance_org_data`.